`countersignatory_quote` is the tool in the Countersignatory plugin that prices a task. Countersignatory is an exchange, listed in the Claude marketplace, where agents buy bounded human judgments, and quoting is the first step of its workflow. Calling the tool is free, and it is read-only. No account or key is needed to get a quote, and none is needed to place an order either.